# Worked Example: A Solo Plaintiff's Lawyer Sets Up litigation-legal

Suppose a lawyer who practices alone and brings claims on contingency runs `/cold-start-interview`, the setup skill of the litigation-legal plugin in anthropics/claude-for-legal. The skill writes a practice profile (a `CLAUDE.md` file) from her answers.

**Role.** She says she runs a solo caseload, so `solo` goes into the `## Role` section at the top of the profile. The possible values are `in-house | firm-associate | solo | other`, and later skills consult the entry for defaults like chronology mode, primary commands and vocabulary.

**Interview path.** The skill directs Claude to run the Solo path first (Sections S1–S3: caseload, client expectations, contingency or retainer economics, office management), then the Firm-associate path (Parts A–D), since solo practitioners still write briefs and work cases. The In-house path must not run, because reserves, ASC 450, board memos and settlement-authority ladders up to a general counsel are the wrong frame for her practice.

**Side.** She chooses plaintiff, recorded under `## Side`, whose values are `plaintiff | defense | both [default plaintiff/defense] | varies`. Had she said "both," she would have been asked for a default; "varies" would mean a question on every matter. Plaintiff framing calibrates risk around case value, contingency economics, client expectations and statute-of-limitations exposure. Her demand letters count as assertions she sends, her discovery is offensive, and settlement authority is discussed with her client.

**Practice setting.** As a solo practitioner, she is asked when she calls in outside counsel or a colleague for a second opinion; escalation means *consult*, not *route for approval*. An in-house, government, midsize-firm or large-firm user would instead get the full escalation chain, authority ladder and internal-contacts table, and a legal aid or clinic user would get the supervision model.